**Pinning an older API version to keep a custom `temperature` on Claude Mythos Preview?**

*I heard the sampling settings disappear in Claude API version `2026-10-21`. My workaround: never upgrade, and keep tuning `temperature` on Claude Mythos Preview. Any holes in that?*

Yes, that plan fails for the model you named. On API versions earlier than `2026-10-21`, a non-default value for `temperature`, `top_p` or `top_k` returns a 400 error on Claude Mythos Preview, and also on Claude 4.7 and later models. Holding back your API version therefore doesn't let you tune these settings on any of those models. Version `2026-10-21` is stricter still, since it removes the parameters and returns a 400 error when they're sent. Drop them from your requests and use prompting to shape the output.